# Memo: Where to Spend on Accuracy for the Billing Help Agent

**To:** Help desk engineering
**About:** The Claude Managed Agents (beta) agent that answers customer questions one at a time

Three proposals came in for making answers more reliable.

**Proposal A: three solver agents and a vote.** Not recommended. An agent that handles one question at a time should work out each answer itself. That excludes rosters of extra solvers, checkers, voters or auditors that redo or grade the same answer. It also excludes the client-side equivalents: a re-check loop, a second session or another model call that checks the answer, votes on it or asks for a new one. Every added pass multiplies what each answer costs, and a strong emphasis on accuracy does not change the rule. The exception is a requester who explicitly asks for a checker. In that case it gets built, along with a statement of what it adds to the cost of every answer.

**Proposal B: strengthen the single agent.** Recommended, in three parts:

- Supply the billing documents and tools the agent needs.
- Instruct it in the `system` prompt to check its own work before replying.
- Set effort above the model's default through `model: {"id": ..., "effort": ...}`.

If the agent runs on Claude Fable 5.2 or Claude Mythos 5.2, a setting above `high` is justified only where the team has measured a gain.

**Proposal C: an advisor.** Still open. An advisor is something the agent consults mid-turn. It is not counted as an extra pass over the answer, so the objection to Proposal A does not apply. Adopting one is a separate decision, independent of A and B.